**Why an image or document in a tool result can be rejected**

A tool that answers with an image block or a document block will have its result rejected by the Claude API when the call came from code that Claude is running in a code execution container. Such calls take text alone, so every answering `tool_result` needs a `content` value that is either a plain string or made of `text` blocks:

```json
{
  "type": "tool_result",
  "tool_use_id": "toolu_abc123",
  "content": "Error: Query timeout - table lock exceeded 30 seconds"
}
```

Any other block type fails the same way. The limit belongs to programmatic tool calling, available with `code_execution_20260120` and later versions of the code execution tool.